**A Claude request that succeeds but caches nothing**

A developer can add a cache breakpoint (`cache_control`) to a short prompt, receive a normal Claude API response, and still have nothing cached. Claude raises no error when content falls below the minimum prompt caching length, which varies by model and is 4,096 tokens on Claude Haiku 4.5. The request just runs uncached. The way to spot this is to inspect the response's `usage`, where a value of 0 appears for both `cache_creation_input_tokens` and `cache_read_input_tokens`.